**Q: Task 4 of the initiating-coverage skill has 4 mandatory charts and 25 required ones. So the minimum is 29, right?**

A: No, the minimum is 25. In this skill, part of the equity-research plugin in Anthropic's financial-services repository, the four mandatory charts are counted among the 25 required charts. They appear inside the required list with a `[MANDATORY]` tag, and the chart index says they "Must be present". The four are:

- chart_03: Revenue by Product, drawn as a stacked area chart
- chart_04: Revenue by Geography, drawn as a stacked bar chart
- chart_28: DCF (discounted cash flow) Sensitivity, drawn as a heatmap
- chart_32: Valuation Football Field, which uses horizontal bars to show the low-to-high price range from each valuation method

The other 21 required charts bring the set to 25.